By habit, database administrator Ingrid gives new applications a role that can read and write rows and nothing more, and she applies schema changes by hand. A ticket arrives requesting a database for the service that will handle company sign-in for Claude Code.

Her usual role is too narrow here. The service is the Claude apps gateway, a self-hosted layer between Claude Code clients and the model provider, and it runs its own schema migrations at boot. Its PostgreSQL role therefore has to be able to create and alter tables.

Ingrid provisions a database on PostgreSQL 11 or later (versions 11, 12 and 13 need Claude Code v2.1.290 or later on the gateway server), grants the role those rights, and hands over the connection string for `store.postgres_url` in `gateway.yaml`. On the first start against the fresh database, stderr shows lines such as `migration 1 applied`.